**How to publish a Linked billing app**

Linked billing is part of Claude Platform OAuth, a beta service. A customer links their organization to your app, and Anthropic charges that organization for the Claude API requests you bill to it. A new app accepts only its named test users until you publish it from the Claude Console, which requires the Admin role.

*Start with DNS.* Publishing can ask for a TXT record proving that you control the app's domain, and a DNS change can need up to 48 hours. Use the **Prove your domain** step in the checklist on the app's page to set the homepage and get the record early.

*Check the prerequisites.*

- The homepage is set, either in that step or on the **Appearance** tab.
- The homepage is on your own domain. A hosting service's shared domain doesn't qualify.
- You can edit that domain's DNS records, unless your organization has already proven it.
- Client authentication is set up, because publishing is blocked without it.
- Every redirect URI is on the homepage's hostname, minus any leading `www.`, or on a subdomain of it. The domain rules make exceptions, such as redirect URIs on `localhost`.

*Submit.*

1. Save unsaved changes on the app's tabs, then click **Submit for review** on the app's page.
2. If **Prove your domain** appears, add the TXT record where you manage DNS and click **Check**. Click **Continue** once the domain reads **Proven**.
3. If **Include your connectors** appears, read the rules for submitting connectors with the app's review before selecting any.
4. If a terms checkbox appears, select it. The dialog box calls the Linked Billing Beta Terms the Linked Billing Terms.
5. Click **Submit for review** in the dialog box.